**Models marked `unreachable` while inference works**

Older Claude Code versions could show a confusing pattern on Amazon Bedrock: inference succeeded, yet the setup wizard marked models `unreachable` or requests failed with `unable to get local issuer certificate`. It occurred behind a TLS-inspecting proxy with its root certificate present only in the OS store. With **Use credentials already in my environment** selected, the credential lookup for the wizard's model checks consulted just the runtime's default certificate store. Updating to v2.1.261 or later resolves it.